**Accumulator helpers separate reacting from assembling**

An SDK accumulator helper lets a Claude API client treat two tasks independently: reacting to tool input fragments and assembling them. The client can act on each fragment on arrival while the helper builds the full input. In this Anthropic Python SDK code, `stream` comes from `client.messages.stream(...)`, the loop only prints, and the complete input is read from the final message.

```python
for event in stream:
    if event.type == "input_json":
        print(event.partial_json, end="", flush=True)
final_message = stream.get_final_message()

for block in final_message.content:
    if block.type == "tool_use":
        print(f"Complete tool input: {block.input}")
```